**Briefing for administrators: control and deployment of Claude Cowork**

**Why controls matter.** Claude Cowork, Anthropic's product for delegating tasks to Claude, takes real actions on files and in connected tools. Its controls exist at two levels, the individual user and the organization.

**What users control.** Each user picks the folders and tools that Claude can access, and Anthropic says Claude is designed to work only within that selection. Deleting anything needs the user's approval. When permissions settings are enabled, Claude shows its plan and waits for approval before anything significant. Redirecting or stopping Claude is possible at any time.

**What admins control.** For Teams and Enterprise use, administrators have three levers:
- setting access by team
- managing spend limits
- controlling tool permissions by department

**Monitoring.** Cowork activity streams through OpenTelemetry to the organization's SIEM, its security information and event management system.

**The browser setting.** Cowork has a built-in browser that Claude opens for web tasks. It is offered in the Cowork desktop app on Pro, Max, Ultra and Team plans. Enterprise admins manage it in Organization settings → Cowork.

**Where Claude is accessed.** An organization can use a Claude account or its own cloud provider. Anthropic names three cloud routes for accessing Claude: Amazon Bedrock, Gemini Enterprise Agent Platform and Microsoft Foundry.